**Q: A colleague saved an edit to our plugin in claude.ai minutes before my API upload, and my build never reached members. Related? How do I force it?**

It may be. The Claude Enterprise Plugins API normally serves an upload to an unpinned plugin once it is stored, but on rare occasions it stores the version without serving it. One case is when a version saved in claude.ai is still waiting for its scan.

To serve your build, pass its version ID as `served_version_id`, here in Python:

```python
client = anthropic.Anthropic()

plugin = client.organization.plugins.update(
    "plugin_01Hq3vX8kZcN2mB7pR4tY9wL",
    served_version_id="pluginver_01Jd5sK2nQ8wE4rT6yU1iO3p",
)
```

This request also pins the plugin. Later uploads are then stored without being served until someone chooses them, and the plugin cannot be unpinned. With content scanning on, the version must be one that members can be served.